Hookify, a plugin in anthropics/claude-plugins-official, triggers its rules on regex patterns, and its writing-hookify-rules skill lists eight common metacharacters, the symbols that carry special meaning in a pattern:

- `\s`: whitespace (space, tab, newline)
- `\d`: a digit (0-9)
- `\w`: a word character (a-z, A-Z, 0-9, _)
- `.`: any character
- `+`: one or more
- `*`: zero or more
- `?`: zero or one
- `|`: OR